Can you change the repository's workflow files and grant `id-token: write` there? Does your Anthropic organization let you create federation rules, federation issuers and service accounts in the Claude Console? Have you copied the Anthropic organization ID from the Organization page, `platform.claude.com/settings/organization`? Each answer needs to be yes before you connect GitHub Actions to the Claude API, because these are prerequisites of Workload Identity Federation (WIF), the feature that exchanges a GitHub identity token for a short-lived Anthropic access token.